A developer building a UI testing tool sends full-desktop screenshots to Claude and asks for the position of tiny toolbar icons. Large panels are located well, but the points for small icons drift off their targets.

When Claude downscales an image to fit the model's limits, small elements lose coordinate precision. The Claude API leaves two ways to handle fine targets.

One is to crop the region of interest, such as the toolbar strip, and send only that crop. Claude's answer is then relative to the crop, so the tool adds the crop's origin back in its own Python code:

```python
full_x = x + crop_left
full_y = y + crop_top
```

If the crop is itself large enough to be resized, rescale before adding the offset. The other option is a high-resolution-tier model, which allows a 2,576 px edge and 4,784 visual tokens, against 1,568 px and 1,568 tokens on the standard tier.